One step in replacing a Claude Enterprise MCP tunnel marked "This is a beta tunnel" can't be undone, so the Owner should identify the right tunnel by its old domain. There are no connect or setup tokens on that tunnel that need revoking in advance. After the old install is stopped, the Owner opens the tunnel's three-dot menu and chooses **Archive**, which is permanent.